**When a TRES Finance roll-forward needs transaction dates**

A user who wants the dates or details of individual transactions behind an asset movement summary needs a second TRES Finance export, the Transaction Ledger. The tres-report-advisor catalog in the TRES Finance plugin for Claude Code advises exporting it alongside the summary, because the summary stays at an aggregate level and carries no individual transaction dates. The report with this limitation is Asset Roll Forward.